**One very long span and one very short one at the top of a session trace**

Near the top of an OpenTelemetry trace for a Claude Managed Agents chat request, two spans may stand out. In an example trace, one stretches across almost the entire timeline and the other finishes quickly at the beginning. The long one is `anthropic.sessions.events.stream`, which streams the session's events, and the short one is `anthropic.sessions.events.list`, which lists them. Both result from the application starting the Anthropic SDK's session tool runner.